Plain text and code files make poor test uploads for the beta file checks in Claude Enterprise's Inference hooks, because they might not be checked at all. Pick another kind of file that your rules deny, wait about a minute after enforcement begins, and upload it in a chat on claude.ai. Success means the file is refused and your AI security server's records show the deny. Should it pass instead, review your rules along with **Mode**, **Enforce verdicts**, **Who is inspected**, **Requests inspected (%)**, and **Recent errors**.